**If I keep the token cap small, I'll just get a shorter, cut-off summary, right? I'm on the Java SDK.**

That's a mistaken assumption: you'd get no summary at all. In on-demand compaction (Claude API beta, header `compact-2026-09-04`), where you ask Claude to summarize a conversation instead of replying, a call that reaches its token limit returns no summary.

The limit is `max_tokens`, spelled `maxTokens` in Java and PHP and `MaxTokens` in C# and Go. It caps the whole call, so any thinking done before the summary draws from the same allowance. Anthropic's examples, which use `claude-opus-5-6`, give the compaction request `max_tokens=16000`. Confirm that the stop reason is `"compaction"` before you replace any history.